**One slow MCP server keeps hitting the idle limit. Do I have to raise it for everything?**

*My build server goes quiet for ages while it works, but the other servers in Claude Code are fine as they are.*

No, you can target that one server. Claude Code (v2.1.187 or later) aborts an MCP tool call when the server sends no response and no progress notification for the length of its idle window. That window normally comes from `CLAUDE_CODE_MCP_TOOL_IDLE_TIMEOUT`, or from the defaults of 5 minutes for network servers and 30 minutes for stdio servers.

A per-server `timeout` in `.mcp.json` raises that server's idle window to at least the `timeout` value. The condition is that the `timeout` is at least 1000. Give your build server a suitably large one and leave the environment variable alone.